**We want a teammate's key to see the Activity Feed but not the Access Transparency transparency log. Which scope do I leave off?**

There isn't one. The transparency log (in beta, part of Access Transparency for eligible customers) is the signed, append-only record of your Access Transparency events, and it has no permission of its own. You read it with a Compliance Access Key carrying `read:compliance_activities`, which is exactly the key and scope the Activity Feed uses.

Any key that can read your organization's Activity Feed, whether it belongs to your organization or to its parent, can therefore read the entire log. That access covers the entry bundles too, which hold the event fields committed for each log entry.